**Keeping access controls from blocking Anthropic's EFS accounts**

Anthropic's service accounts must be able to reach `storage.googleapis.com` for a customer-owned Google Cloud Storage bucket in Enterprise Frontier Safeguards (beta on Claude Platform). Three kinds of control in your organization deserve a look. Any IAM deny policy should leave those accounts out of its reach, and so should any IP filtering. The third is a perimeter, where those accounts have to be admitted to the storage service from any source. You do that with an ingress rule on the VPC Service Controls perimeter.